Some ideas need to be talked through before they can be written down. For that situation, as well as for brainstorming, asking a quick question or working through a problem, a person can hold a natural spoken conversation with Claude on mobile. Anthropic calls this capability of the Claude apps voice mode, and it described the feature in an article published on November 20, 2025.